`to_session_thread_id` and `to_agent_name` identify the recipient on an `agent.thread_message_sent` event, which Claude Managed Agents (beta, Claude API) emits to the sender's output stream when an agent-to-agent message is sent. `to_session_thread_id` is the public `sthr_` ID of the thread the message was sent to. `to_agent_name` is optional (string or null) and names the callable agent that the message was sent to. The name is absent when the message went to the primary agent.